# Decision guide: a parent-level key or a child organization key?

Once a company enrolls in Claude's centralized management (in beta on Enterprise plans), API keys can come from two places: the parent organization console at admin.claude.com, or an individual child organization under that parent.

| Need | Where to create the key |
|---|---|
| Reach every organization under the parent | Parent console |
| Read sign-ins or other parent-level events, such as changes to Require SSO | Parent console; single-organization keys can't read them |
| Work inside one child organization | That child organization, whose admins can still create keys scoped to it |

**Choosing the parent console.** At least one Claude Enterprise organization must be under the parent. Select "Create key", give it a name and scopes, select "Create", then "Copy key". Store it safely, since you can't view it a second time. Compliance scopes such as `read:compliance_activities` open the Compliance API, while `read:rbac_groups` and `write:rbac_groups` cover reading or managing groups and their members. The scope `delete:compliance_user_data` allows permanent deletion of data in any organization under the parent and needs confirmation before the key is created.

**Choosing a child organization.** Its admins can't create a cross-organization key or turn a disabled one back on. In a Claude Enterprise organization, the primary owner can also create keys with `read:org_audit` or group scopes for that organization. Such keys still reach all of the parent's groups.

**Telling keys apart later.** The Organization column of the parent's API keys page shows the parent's name for keys made there. A cross-organization key made from a child shows the child's name with a warning icon and keeps working. Each key's actions menu disables, re-enables, or deletes it.